Guardrails, the primary target and the stopping metric all follow from the goal picked for an eval hill-climb on a Claude-powered app. The primary target is what the analyzer is pointed at in each round. The stopping condition is phrased against the goal's metric. Guardrails cover every other recorded metric: each becomes a constraint that must not regress outside noise, rather than something the loop tries to improve.